**Is matter-briefing one of the subcommands of matter-workspace in the litigation-legal plugin? I want a summary of one case for a portfolio review.**

It's a separate command. In Anthropic's litigation-legal plugin, `/litigation-legal:matter-briefing [slug]` takes no subcommand and produces a briefing on a specific matter, which the plugin describes as useful for in-house portfolio review. For example:

```
/litigation-legal:matter-briefing zenith-renewal
```

By contrast, `/litigation-legal:matter-workspace` manages the workspaces themselves through its `new`, `list`, `switch`, `close` and `none` subcommands. For your review, the briefing command is the one to use.